**Lookup table: which span attribute answers which question about a Claude Managed Agents session**

OpenTelemetry records a Managed Agents session as spans, each one a step such as an agent turn or a tool use. The attributes below select the right spans and then expose what they hold.

| Question | Where to look | Attribute |
| --- | --- | --- |
| Which spans make up one thread? | Group spans | `gen_ai.conversation.id` (the session thread ID) |
| Which spans make up the whole session? | Group spans across traces | `anthropic.session.id` |
| What was the system prompt? | The thread's first turn span | `gen_ai.system_instructions` |
| What went into a turn? | Turn span | `gen_ai.input.messages` |
| What came out of a turn? | Turn span | `gen_ai.output.messages` |
| What was a tool given? | Tool span | `gen_ai.tool.call.arguments` |
| What did a tool return? | Tool span | `anthropic.tool_result.content` |

The trace ID is absent from the table on purpose. A later request sent from a new root trace places part of the session in a different trace. A session with multiagent orchestration on can also have several threads, so thread and session need separate IDs. Ordered by start time, one thread's spans read as a transcript.

A turn span is named `anthropic.session.turn`. Its input covers your messages and tool results, `system.message` events, and messages from other threads. Its output covers the agent's messages, tool uses, and tool results.

The last five rows need the Full content mode (`content` in the SDK), because the default, Metadata only, omits prompts and responses. For an organization with a HIPAA or FERPA data-handling restriction with Anthropic, destinations export only metadata whatever their content mode. Content above the per-span limit, 0.75 MB by default, is shortened and marked with `anthropic.content.truncated` set to `true`.